**Hooks for deterministic control of tool calls**

Hooks are how a Claude Agent SDK agent runs deterministic logic on tool calls, whether to audit, block, or transform them. There are two routes: pass callbacks in the `hooks` parameter, or define shell scripts in `settings.json` and load them via `settingSources`. This TypeScript example uses both, with `auditBash` standing for a callback you write:

```typescript
options: {
  settingSources: ["project"],
  hooks: {
    PreToolUse: [{ matcher: "Bash", hooks: [auditBash] }]
  }
}
```